**No need to work out the Google hostname yourself**

Priya, a DevOps engineer, is switching her team's Claude Code setup from a single Google Cloud region to the broader `eu` location. She has begun drafting a lookup table that maps each location to a server address, assuming she must supply the address.

Claude Code does that mapping itself on Google Cloud's Agent Platform, formerly Vertex AI. The `CLOUD_ML_REGION` environment variable accepts `global`, a multi-region location such as `eu` or `us`, or a specific region such as `us-east5`, and Claude Code picks the correct hostname for each form. For multi-region locations, those hosts include `aiplatform.eu.rep.googleapis.com` and `aiplatform.us.rep.googleapis.com`. Priya only sets the variable:

```bash
export CLOUD_ML_REGION=eu
```

She should still check that her model is offered in `eu`, since availability varies by location.